**First time doing this: once the EFS terms are signed, am I done with the access step?**

One more item is required. For Enterprise Frontier Safeguards (EFS, in beta) on Claude Platform on AWS, access arrives only when you've accepted the terms and Anthropic holds a record that your organization doesn't process protected health information (PHI). When the Verification Portal asks about PHI, follow its prompts. When it doesn't, ask your Anthropic account team to add the record. Be aware that the record rules out HIPAA readiness for that organization. A company with both a Business Associate Agreement and Legacy Zero Data Retention shouldn't make this confirmation for its current organization and should use EFS in a new one instead.